The `/workspaces` path in the Zoom Rooms API lists and creates workspaces, and `/workspaces/{workspaceId}` gets, updates and deletes a single one. A further subpath returns a workspace's QR code. The partner-built Zoom plugin's `rooms.md` inventory (anthropics/knowledge-work-plugins) lists these calls under the Workspaces tag with the following operation IDs:

```
GET    /workspaces                         listWorkspaces
POST   /workspaces                         createWorkspace
GET    /workspaces/{workspaceId}           getWorkspace
PATCH  /workspaces/{workspaceId}           updateWorkspace
DELETE /workspaces/{workspaceId}           deleteWorkspace
GET    /workspaces/{workspaceId}/qr_code   getWorkspaceQRCode
```